Before approving a pull request, a team lead wants a short checklist. The change adds a chat bot that calls an outside service and saves data about the people who use it, and she wants to know which habits a well-built example of this kind shows.

The Zoom plugin's Team Chat samples reference names four best practices in Zoom's `unsplash-chatbot` sample, an image search bot that calls the Unsplash API and stores data in a database:

1. API rate limiting handling
2. Error handling for external APIs
3. Database connection pooling
4. User data privacy

The first two concern the third-party API the bot depends on, the third concerns its database (SQLite/PostgreSQL in this sample), and the fourth concerns its users' data. She can compare the pull request against these four items and against the sample's code at github.com/zoom/unsplash-chatbot.